**Timeline of a session: where Claude Code 2.1.300 changes apply**

The changes below are arranged by the stage of work in Claude Code at which each one matters.

**At start.** In Claude Desktop's Code tab, managed settings are applied when `forceLoginGatewayUrl` names an Anthropic-operated gateway serving the session's hostname. The gateway has to be reachable at this moment.

**On API requests.** The local session transcript now also records the system prompt, tools and parameters of each request, which lets a transcript the user chooses to share reproduce a request exactly. In OpenTelemetry, the `api_request` event reports cache writes by lifetime through `cache_creation_5m_tokens` and `cache_creation_1h_tokens`. Trace spans include GenAI semantic-convention attributes such as `gen_ai.provider.name`, `gen_ai.conversation.id`, `gen_ai.tool.name` and `error.type`.

**While agents work.** A mod, which extends Claude Code, can call `$.ui.view({ agentId })` to show an agent's transcript in the main view when the user asks. The call `$.ui.view({})` goes back.

**When sharing a mod.** With the built-in `plugin-authoring` skill, Claude checks a mod's files for keys before opening them. Scanning a folder outside the project requires asking first.

**When work with Managed Agents is done.** The `claude-api` skill leaves Managed Agents sessions where they are. Archiving or deleting them happens only on the user's request.

**At exit.** Background commands are asked to stop, and those still running after 1.5 seconds are force-killed. Previously they could be left running in fullscreen mode.